Ingrid maintains a repository that is both a plugin and a catalog of plugins for her design agency. She and a colleague run the same check on it, and she wonders which files are actually being read.

`claude plugin validate <path>` in Claude Code reads the manifest at the path it is given. For a plugin directory that is `.claude-plugin/plugin.json`. For a marketplace directory, meaning a catalog that plugins are installed from, it is `.claude-plugin/marketplace.json`. A directory holding both gets both validated. Before Claude Code v2.1.289, such a directory was validated as a marketplace alone, so Ingrid and her colleague should compare versions.

For a marketplace, a problem in an entry's own manifest is prefixed with the entry index, which shows her which plugin to open:

```text
plugins[1] plugin.json → json: ...
```